Markifact's Keyword Research MCP goes beyond keyword metrics like search volume and difficulty. As described in the Claude marketplace listing for the Keyword Research by Markifact plugin, it adds Google Trends data and live search results, and it finds the keywords that competitors rank for and the keywords they bid on.